A podcast producer is planning an episode in a conversation with Claude and realizes he needs a short drum sound for the intro. He would prefer not to break off and open another program to look for one. The Splice connector for Claude handles this: it lets users search Splice's catalog of royalty-free samples without leaving Claude.

A connector links Claude to an outside tool, and what each creative-tool connector does depends on that tool. For Splice, the function described in the Claude changelog is catalog search. Once Splice is connected, the producer can run the search from within Claude, where he is already working. Splice was announced together with connectors for Ableton, Adobe for creativity, Affinity by Canva, Autodesk Fusion, Blender, Resolume Arena and Wire, and SketchUp.